**Updating a Claude Code self-hosted runner to v2.1.339 with a ConfigMap already mounted**

*We've had a ConfigMap under `~/.claude` for a while, and our wrapper script copies files from it into each session. I assume the upgrade to v2.1.339 changes nothing for us?*

It does change things, so review first. In Claude Code self-hosted environments (public beta, Team and Enterprise plans), once you update to v2.1.339 or later, sessions use the settings, rules, hooks and `env` in any Kubernetes ConfigMap or Secret mounted at or below the runner's host config directory (`~/.claude` by default). Check the contents of every such volume before updating.

Your wrapper needs attention too. A wrapper script or hook that copies or links files from the volume into a session's `CLAUDE_CONFIG_DIR` should add only the files that are missing there.